**Claude Code Base Action: adding the `ANTHROPIC_API_KEY` secret**

The Claude Code Base Action (`anthropics/claude-code-base-action`) runs Claude Code in GitHub Actions, and its README has users store the Anthropic API key as a repository secret. The steps are:

1. Go to the repository's Settings.
2. Navigate to "Secrets and variables" → "Actions".
3. Click "New repository secret".
4. Name it `ANTHROPIC_API_KEY`.
5. Paste the API key as the value.

The workflow then reads it with `anthropic_api_key: ${{ secrets.ANTHROPIC_API_KEY }}`.